The person who matters most when a business answers a false or unfair review is the next customer reading the exchange, who is watching how the business behaves under provocation. The reviewer is not the audience. From that premise follows a restrained reply that keeps calm, fixes a single point of fact and then ends. This reasoning and the reply pattern built on it are set out in review-reputation, a skill within Anthropic's Small Business plugin.